**A growing conversation: cache it, count it or compact it**

As a Claude conversation gets longer, a developer may want to cache the prompt, count tokens, or compact the context. Compacting relies on beta features, either on-demand compaction or threshold compaction, and context editing, Resumable Messages and message threads are beta too. Counting tokens involves no beta feature. Neither does prompt caching, whether automatic or with explicit breakpoints, for 5 minutes by default or for 1 hour, with cache diagnostics available. This is the status on Claude Models on Google Cloud (Anthropic managed), the Claude API that Anthropic runs for Google Cloud projects.